A developer using a server tool, for example web search, with the Claude API may notice prompt cache writes in the usage data that none of their own `cache_control` settings asked for. These come from the automatic caching of server tool results. They carry the 5-minute duration, so the `cache_creation` object within `usage` reports them as `ephemeral_5m_input_tokens`.